Finishing a hands-on Anthropic Admin API session means dropping the `org:admin` token from the shell and moving the `ant` CLI off the `admin` profile. The destination is whichever profile was marked active before the login; if that was none, or `admin`, pick a different one. Someone who has no other profile can only log out completely, at the price of losing all profiles and credentials.

```bash
unset ANTHROPIC_AUTH_TOKEN
ant profile activate <previous profile>
# only when no other profile exists:
env -u ANTHROPIC_BASE_URL ant auth logout --all
```